**Our base template sets `HTTP_PROXY`, `HTTPS_PROXY` and a long `NO_PROXY` list on every container. Copy all three to the MCP tunnel?**

No. For a Claude Enterprise MCP tunnel behind an HTTP forward proxy, keep only `HTTPS_PROXY`, set on the setup component and the tunnel client. Leave `HTTP_PROXY` unset. The `NO_PROXY` list is unnecessary, since the stack's connections to Anthropic are the only ones that use the forward proxy.

That narrow scope has a consequence to plan for. The setting does nothing for other outbound traffic, so image pulls and similar connections must have their own path out of your network. Arrange that path as a prerequisite, for a new install and for a running stack alike.